To rehearse a holiday rush, the developer of a campsite-reservation assistant keeps a duplicate lead agent that differs only in pointing at a staging MCP server. The duplicate keeps drifting from the original.

Claude Managed Agents (beta) offers agent configuration overrides, supplied when a session is created. They can replace the MCP servers of the agent that the session runs, so one saved agent serves both the rehearsal and the real thing.

The replacement also reaches the agent's `self` copies. These are copies of the lead, allowed by a `{"type": "self"}` entry in a `predefined_agents` list, and in the rehearsal they use the staging server too. Agents listed by ID are unaffected by overrides and keep the servers in their own definitions, so a saved booking helper would still call its usual server. That list belongs to the `multiagent_20261001` type, not available on Amazon Bedrock.